**Removal is separated from reading and writing review files**

Deleting review-file versions and working with their contents are split within one IAM role in the Amazon S3 Terraform file for a customer-held bucket in Claude Platform's Enterprise Frontier Safeguards (EFS). The review role's `s3:PutObject`, `s3:GetObject` and `s3:ListBucket` statements each carry this exclusion:

```hcl
StringNotEquals = { "aws:SourceIdentity" = "anthropic-efs-review-removal" }
```

Conversely, `s3:ListBucketVersions` and `s3:DeleteObjectVersion` on `review-cases/*`, `review-summaries/*` and `review-notices/*` are allowed for that identity alone, through `ReviewRemovalListsVersions` and `ReviewRemovalDeletesVersions`. The source identity on both sides of the split is `anthropic-efs-review-removal`.